Each Monday, a school administrator copies attendance figures from a web portal into an old desktop program. A developer offers to have Claude do the clicking and typing on the office machine, using Claude Fable 5.2 through the district's Amazon Bedrock account.

The relevant pieces are the SDK classes that connect browser use or computer use to your own browser or desktop. They are the link between Claude and a machine that the developer runs.

For this model on this platform, they aren't something to rely on. Anthropic's docs list neither Claude Fable 5.2 nor Claude Mythos 5.2 on Amazon Bedrock for these classes, and Bedrock serves both models on `bedrock-runtime` only. The developer should check whether the first-party Claude API supports the classes for the chosen model, or design the automation another way.